Claude Duet, Anthropic's agent that works across a user's accounts, is designed not to see passwords entered in its sign-in form, browser cookies, or the sign-in tokens for connected apps, and it can't save them to its memory. These pass through separate machines that the model can't access. The approvals and safety checks that govern what the agent does run on those machines too. Claude Duet keeps credentials separate from the agent in the same way as Claude Managed Agents, the infrastructure businesses use to run agents in production.